**Saving the settings file is only half the fix**

"I corrected the typo and saved it, so why is nothing different?" asks a developer working on a quiz generator for driving schools. She edited `.env`, the settings file of her self-hosted Claude Managed Agents Docker Compose stack, which runs on one machine for development.

A correction in `.env`, whether a repaired `ANTHROPIC_API_KEY` (her Claude API key) or a new `CMA_DOCKER_SOCKET` path to the Docker daemon's socket, is applied by bringing the stack up again:

```bash
docker compose up -d
```

The terminal she uses matters. The one she keeps for the `ant` CLI has `ANTHROPIC_BASE_URL` set to `http://127.0.0.1:8400`, her own server. Compose would pass that value along, and the server would call itself in place of the Claude API. She runs the command in the terminal reserved for `docker compose`, unsetting `ANTHROPIC_API_KEY` first if that shell sets it.